A business school student is writing about how a tool made for personal use becomes a company. She needs a case where demand arrived before any product did.

Kindora, a funder prospecting platform for nonprofits built with Claude, fits her brief. Justin Steele first wrote a Python prototype to find funders for his own nonprofit. The approach worked well enough that other nonprofit leaders started asking him to run matches for them. He realized it could serve the thousands of small and mid-sized nonprofits unable to afford enterprise prospecting tools or the staff to run them.

Steele and co-founder Karibu Nyaggah, a business school classmate of 25 years, started building Kindora in April 2025. According to Anthropic's case study, they hired a developer to help move the prototype toward a real product.